**Adding frontier AI to cybersecurity and engineering workflows**

One organization found a practical way to bring further frontier AI capabilities into its cybersecurity and engineering workflows without leaving its existing cloud operating model. It also reported simpler access to Claude and a better experience for key users, including its Claude Code engineers. That account comes from Principal Research Scientist Jonathan Echavarria, whom Anthropic quotes on the benefits of Claude Platform on AWS.